**Giving each service its own access to Claude**

Three small services run a wine club's online shop: a pairing assistant, a newsletter drafter and a reporting job. The developer had started a spreadsheet of who may call what, planning to enforce it in application code.

Claude Platform on AWS makes that unnecessary, because AWS IAM (Identity and Access Management) policies decide whether a call is allowed. Every API route corresponds to an IAM action under the service prefix `aws-external-anthropic`. Sending a message with `POST /v1/messages`, for instance, is governed by `aws-external-anthropic:CreateInference`.

The developer can allow or deny individual actions in each service's policy, or begin with one of the managed policies built for common access patterns:

```text
AnthropicReadOnlyAccess
AnthropicInferenceAccess
AnthropicLimitedAccess
AnthropicSelfHostedEnvironmentAccess
```

The rules then live in AWS policies instead of the spreadsheet.